A freelance developer maintaining a booking website has a list of bad tests and little time. One fails, two give inconsistent results, and she also wants to confirm that a visitor can still get from the search page to checkout. Knowing which tests are bad is only half of what she needs from her agent.

The Endform plugin in the Claude marketplace goes past detection. Endform is a service that runs an existing Playwright suite in parallel, and its listing says that the plugin lets an agent find failing, flaky, and slow tests, "then fix or quarantine them or verify user flows in a remote browser." For her list, the agent can fix a test or quarantine it, meaning set it aside. For the checkout question, the agent can verify that user flow, the sequence of steps a visitor takes, in a remote browser.